**Q: I get an SSH error whenever I update a plugin from `/plugin` in Claude Code. Can I steer it toward HTTPS?**

Yes. Claude Code has an environment variable for this case: set `CLAUDE_CODE_PLUGIN_PREFER_HTTPS=1` when an SSH error appears as you install or update a plugin, including from the `/plugin` panel.

Where you set it matters. The variable belongs in the shell you start Claude Code from, so set it there before launching the session. In Bash or Zsh:

```shell
export CLAUDE_CODE_PLUGIN_PREFER_HTTPS=1
claude
```

With the session started from that shell, open `/plugin` and repeat the install or update that produced the SSH error.